A teaching assistant named Oyelaran is preparing a terminal demo for a programming class. She wants students to watch Claude Code handle one task while spending as little as it can, then again while spending as much as it needs.

Claude Code's `--effort` flag fits this. Effort is the signal for how hard the model works, and the flag sets a level at launch for that session only. Starting from an empty folder outside any repo, she launches the low run:

```bash
mkdir effort-low && cd effort-low && claude --effort low
```

The max run is the last of three, after a middle run at the default level. Its command first steps back up out of the previous run's folder, then creates its own:

```bash
cd .. && mkdir effort-max && cd effort-max && claude --effort max
```

She pastes the same prompt into each session and exits one before starting the next.